Claude 3D Builds (beta; Pro, Max, and Ultra plans) lets a person change a 3D design by asking in the chat or by using tools in the artifact. "Change" shows Claude what to alter: click it, click or circle the spot, and describe the change. Parts sets an exact size: open it, choose a part, and type a new value. "Edit by hand" is for drawing a shape yourself.